The governance meeting is over, and Leila, who administers Claude Enterprise for a software company, has a list of decisions to apply: who may build and pass along workflows, whether Claude may run code, how widely workspaces can be opened up, and two lines of standing guidance about house style. She expects to hunt through several screens. All four live in Organization settings. The create-and-share settings there govern customizations such as skills and plugins. Code execution appears as Cloud code execution and file creation (some consoles still show Code execution and file creation) and must be on, along with Skills, before members can use a skill. Projects sharing decides how widely a project can be shared. Organization instructions hold the guidance included in members' conversations on surfaces that support it.